# A Conversation About Google Access for a Claude Tag Bundle

Two engineers at a Claude Enterprise organization are planning a credential in the Claude Tag API, which is in beta and limited to such organizations.

**Priya:** Claude has to call a Google API. Do I generate an access token and store it?

**Marco:** You store the service account's key. Use the `gcp_service_account_key` type, and Claude Tag asks Google for the access token and adds it to Claude's request. In `auth`, `key` takes the text of the Google Cloud service account's JSON key file as a string. `scope` is required too.

**Priya:** We might need two scopes. Is that an array?

**Marco:** No, you write the OAuth scopes in one value with spaces between them. One alone is fine, like `https://www.googleapis.com/auth/devstorage.read_only`.

**Priya:** I was going to put the token host in `allowed_hosts` next to the API host.

**Marco:** There's no need. That list is for the Google API hosts Claude calls, `storage.googleapis.com` for example.

**Priya:** Whose identity do the calls use?

**Marco:** The service account's, unless you add `subject`. That optional field holds the email address of a Google Workspace user for Claude to act as.

**Priya:** So I can add it today?

**Marco:** Only once the service account has domain-wide delegation, and a Google Workspace administrator is the one who grants that.

**Priya:** After I create the credential, can I read the key back to compare it with our file?

**Marco:** You can't. Responses drop each secret field from `auth`, and `key` is one. The same goes for a `bearer` header's `value` and for both the `username` and `password` of a `basic` credential. `scope` and `subject` aren't secret, so those you can check.